Suppose a Claude Managed Agents (beta) session on a self-hosted Kubernetes cluster goes quiet for half an hour and then receives another message. Under the defaults of the `cma-sandboxes` Helm chart, its pod has stopped, but a pod starts again with the existing `/workspace` volume, since that volume lasts until the session ends. This behavior is part of session affinity, which sends all of a session's messages to its own sandbox. The 30-minute threshold is the default of `sandbox.idleTimeout`.